**Q: We just got verified for Claude Mythos 5.2. Is there a faster serving option, and does it need special opt-in headers?**

There is: fast mode, set with `speed: "fast"`. Claude Mythos 5.2 supports it in Messages API requests, and the `fast-mode-2026-02-01` beta header isn't needed.

On the Claude API the price matches fast mode for Claude Fable 5.2, at $16 USD per million input tokens and $80 USD per million output tokens. Standard speed on Claude Mythos 5.2 is $8 and $40. For other platforms, check the "Availability of fast mode" list, which names every platform where Claude Mythos 5.2 has it. In Claude Managed Agents, remove `speed: "fast"`.